**Graders that appear in a plugin eval report but aren't scored**

Not every pass/fail check listed in a Claude Code plugin eval report feeds into the score. `tool_used: Skill` is one example of a grader left out of the scoring. So that readers can tell these apart from scoring graders, the HTML report written by `claude plugin eval` labels each of them with a badge reading `plugin-fired indicator`.